**If I open a lesson through the AI School by MakeBox plugin, it gets ticked off as done automatically, doesn't it?**

It doesn't, according to the plugin's Claude marketplace listing. Lessons are handled by the `lesson-navigator` component, which finds, opens and works through AI School by MakeBox lessons and then records completion after the learner confirms. Opening a lesson and having it recorded as complete are separate steps, and the second one follows your confirmation. The listing says to use `lesson-navigator` when the learner asks for a lesson, for the next step, for an exercise, or to mark a lesson done.